**Which settings-level members carry no identifier**

Four of the six members that describe the origin of a Claude Tag channel's `guest_policy` or `instructions` hold identifiers: `slack_channel` and `slack_parent_channel` have `slack_channel_id`, `slack_workspace` has `slack_workspace_id`, and `slack_grid_channel` has a `slack` object. The remaining two have nothing nested listed for them in the schema of the Anthropic Terraform provider's `anthropic_beta_claude_tag_slack_channels` data source. Under `items.sources.guest_policy` and `items.sources.instructions`, that pair is `default` and `slack_default`.

```
default                (no nested attributes listed)
slack_default          (no nested attributes listed)
slack_channel          slack_channel_id
slack_parent_channel   slack_channel_id
slack_workspace        slack_workspace_id
slack_grid_channel     slack
```